The Java LSP (Eclipse JDT.LS) plugin for Claude Code has two requirements. The first is Java 17+, in the form of a JDK (Java Development Kit). The second is the `jdtls` binary. On macOS, the binary is installed with Homebrew:

```
brew install jdtls
```

On Linux, it is installed through the system's package manager.